**After a CLIJSONDecodeError I assumed the run was dead and nothing had been touched. Is it safe to just move on?**

No, both assumptions are wrong for the Python Agent SDK. This error means one message from Claude Code exceeded `max_buffer_size`, and it rolls nothing back. Whatever a tool had already changed remains changed, and the very tool call whose message was too long may have made its change.

The process isn't dead either. If you're holding a `ClaudeSDKClient` open, it gets no further messages after the error, yet Claude Code continues to run and can go on making changes that you won't be told about through that client. Call `disconnect()` on the client before you start a new run with a larger limit.